A developer has just inherited the tracking setup for a fitness app from a colleague who left. She does not know what is being tracked, what values the fields hold, or whether she can fix entries while working in Claude.

The Mixpanel connector for Claude has seven tools for projects, events and properties. Five of them begin with "Get": Get-Projects for projects, Get-Events and Get-Event-Details for events, and Get-Property-Names and Get-Property-Values for properties. The other two begin with "Edit": Edit-Event and Edit-Property. Both events and properties therefore have an editing tool as well as lookup tools, while projects have only Get-Projects. Exploring the event taxonomy is one of the uses named on the connector's listing. She can add the connector from the Claude marketplace on claude.com by selecting "Add to Claude."